**Batch processing, token counting, fast mode and caching via Google Cloud**

Batch processing, token counting, fast mode and prompt caching are all available on Claude Models on Google Cloud (Anthropic managed), which is the Claude API run by Anthropic with Google Cloud handling access and billing. Prompt caching support there has five parts: the 5-minute duration, which is the default; the 1-hour duration; automatic caching; explicit cache breakpoints; and cache diagnostics. To learn which models support any one of these features, consult the Availability section of that feature's page.